**Q: Rapid7 Platform MCP: ten tools, split into two groups. Correct?**

Yes. The Claude marketplace listing for the Rapid7 Platform MCP plugin shows ten tools, and a prefix at the start of each name sorts them into two groups. Four tools carry the `mcpidrcore` prefix and have names of the form `mcp_idr_core_*`, such as `mcpidrcore.mcp_idr_core_list_investigations`. The other six carry the `mcplogsearch` prefix and follow the pattern `mcp_log_search_*`, for example `mcplogsearch.mcp_log_search_list_logs`. The split is therefore four and six, with the log search group being the larger one.